**Briefing: How Four Companies Describe Their Use of Claude**

*Scope.* This briefing summarizes testimonials from BMS, AbbVie, AstraZeneca and Cepheid on Anthropic's Claude for Life Science Teams page. Each point is the company's own claim.

*BMS: company-wide knowledge.* BMS ranked AI as "the single most powerful opportunity" it has to accelerate its mission for patients. It named three things that Claude gives it: agentic capabilities, pace of innovation and security. The stated purpose is to unlock decades of siloed knowledge for every employee.

*AbbVie: current uses and a possible expansion.* AbbVie reported two present roles for Claude. Claude powers AbbVie's Intelligent Medical Insights, which is meant to better serve healthcare professionals, and it anchors the agentic AI ecosystem behind a rapidly growing set of use cases. Wider deployment was described as exploratory: AbbVie said it is "now exploring ways to scale that foundation across all of AbbVie" with Claude Enterprise.

*AstraZeneca: research and development.* AstraZeneca described AI as a defining force that is reshaping how it operates across R&D end-to-end. It said AI-powered R&D lets it derive deeper biological insights, including novel approaches for patient selection. On its choice of model, AstraZeneca pointed to Claude's commitment to mechanistic interpretability, which it said provides a safe, secure and steerable model for its science-first approach.

*Cepheid: regulatory documents.* Cepheid, a Danaher company, described the most specific task of the four. Its assay development team is using Claude to speed up drafting and refining regulatory documentation for diagnostics in development. The testimonial says this benefits more patients by moving faster than a traditional release cycle.